A language tutoring service runs lessons that stretch over hundreds of turns. Its Go backend has home-made code that periodically asks Claude for a recap and splices it into the conversation. The developer is tired of maintaining that code and wants the platform to take over.

Compaction, a beta feature of the Claude API, fits this job: the response can carry a compaction block that holds a summary. Turning it on in the Anthropic Go SDK takes two settings on `anthropic.BetaMessageNewParams`. The `Betas` slice names `compact-2026-01-12`, and `ContextManagement.Edits` gets the `OfCompact20260112` edit, which can be an empty struct.

```go
Betas: []anthropic.AnthropicBeta{"compact-2026-01-12"},
ContextManagement: anthropic.BetaContextManagementConfigParam{
    Edits: []anthropic.BetaContextManagementConfigEditUnionParam{
        {OfCompact20260112: &anthropic.BetaCompact20260112EditParam{}},
    },
},
```

He sends the request with `client.Beta.Messages.New(ctx, params)` and appends each response to the history with `resp.ToParam()`.